"I gave you access to the grant materials in Claude yesterday," a colleague tells Farid, a research assistant. He looks among the workspaces he created and finds nothing, and he also wants to know whether he is allowed to change the instructions.

Claude's project sharing, available for classic projects on Team and Enterprise plans, gives him two places to check. When someone shares a project with you, an email notification tells you about the new shared project and your permission level. That email will show Farid whether he has "Can view", which allows reading and chatting, or "Can edit", which allows modifying instructions and knowledge. The project itself appears in the "Shared with you" tab in his Projects section, where projects other people have shared with him are listed.